**Q: I only have six documents to share. Will the legal-clinic plugin refuse to work until I find more?**

No, it still works, with thinner output. When fewer than 10 materials were shared across the cold-start interview, the setup for the legal-clinic plugin in anthropics/claude-for-legal, the `cold-start-interview` skill adds a `> LIMITED DATA` note at the top of CLAUDE.md, under the written-on date. The note says downstream skills will operate, but `/ramp` covers commands and not clinic-specific procedures, `/draft` uses state defaults instead of local formatting, and `/client-letter` uses generic templates. It advises collecting more exemplars and then re-running the interview to sharpen calibration:

```
/legal-clinic:cold-start-interview --redo
```